`slack_channel_set_up_settings_refused` is an HTTP 400 error code from Set Up Slack Channel (`POST /v1/organizations/claude_tag/slack_channels`) in the beta Claude Tag API, found at `error.details.error_code`. It means the request succeeded in setting the channel up and the `settings` it carried were then refused. The setup is not undone: the channel remains set up with every setting unset, and the error's `details.slack_channel_id` gives the channel's identifier.